**A listed agent's `blocked_domains` or `allowed_domains` next to the session agent's list**

`blocked_domains` on an agent listed in `predefined_agents` of `subagents` does not replace the session agent's `allowed_domains` in a Claude Managed Agents (beta) multiagent session. The listed agent keeps that allow list and blocks its own hosts within it. When the listed agent sets `allowed_domains` instead, its web tool reaches only hosts that both lists cover. For example, if the session's agent allows `example.com` for `web_fetch` and the listed agent allows `docs.example.com`, the listed agent can fetch from `docs.example.com` but not from `api.example.com`.